A Claude Code background session that comes up in Manual mode despite `--dangerously-skip-permissions` or `--permission-mode bypassPermissions` has ignored the bypass request. A related symptom is `bypassPermissions` missing from the `Shift+Tab` mode cycle after launching with `--allow-dangerously-skip-permissions`. Both happen when your acceptance of the bypass warning, the `skipDangerousModePermissionPrompt` key, lives only in `.claude/settings.local.json`. Put `"skipDangerousModePermissionPrompt": true` in `~/.claude/settings.json` and launch a fresh background session.